**Running scheduled Cowork tasks with the laptop closed**

A member of a Claude Team or Enterprise organization may want a scheduled Cowork task to run after closing their laptop, with none of their devices online, or may want to carry the same work from desktop to web to mobile. Both come from running Cowork in the cloud, which places the task on Anthropic's infrastructure. The alternative, a local session, does Claude's work on the user's own computer.